**`command not found` for `claude-science` on Linux**

When a Linux shell answers `claude-science` with `command not found`, the folder `~/.local/bin` isn't on your PATH, the list of folders the shell searches for commands. The Linux version of the Claude Science desktop app (closed; Claude Science is now in Claude) installs its command in that folder. Add `~/.local/bin` to your PATH in your shell profile, then open a new terminal.